An agent for a farm-equipment dealer works with a parts supplier's service and a weather service, each with its own key. The developer has mapped where the agent server connects, and now must account for the additional component he runs that sends those stored keys outward.

In self-hosted Claude Managed Agents, that component is the egress gateway, and running it is optional. If he runs it, the gateway connects to the hosts that he lists for it, and it sends those hosts the credential values that he stores for them. The supplier's host receives the value stored for the supplier, and the weather host receives its own.

The server's list of destinations covers only the server, so it doesn't describe this traffic. His network map needs a separate entry for the egress gateway, naming each listed host and the credential value that goes to it.